A Compliance Access Key made in claude.ai covers one organization. Primary owners and organization owners are the roles that create it there. Creating the key at admin.claude.com is the exception to this single-organization default. Because the access of a key is set at the moment of creation, settle which organizations your Compliance API integration needs before you create it.